# Troubleshooting: the `FastMCP` import fails in an MCP Python SDK project

**Symptom.** A Python MCP (Model Context Protocol) server copied from the Claude Academy lesson "Defining tools with MCP" fails on its first line:

```python
from mcp.server.fastmcp import FastMCP
```

**Likely cause.** The project has version 2 of the MCP Python SDK installed. Version 2 renamed the `FastMCP` class to `MCPServer`, so an import written for version 1 does not work there. The lesson's code, which builds a document server called DocumentMCP, targets version 1.

**Who runs into it.** The course project's own setup installs version 1, so learners who use that setup already have the matching SDK. The problem appears in a project that someone sets up independently and then fills with `FastMCP` code.

**Fix.** Install the SDK with an upper version bound, using this requirement:

```
"mcp[cli]<2"
```

The `<2` keeps the package below version 2, where `FastMCP` still has its original name.

**What should work afterward.** With version 1 in place, the import succeeds and the server can be created in one line:

```python
from mcp.server.fastmcp import FastMCP

mcp = FastMCP("DocumentMCP", log_level="ERROR")
```

The resulting `mcp` object is a complete server. Tool definitions, connections from clients and the routing of messages are all handled by it, so the next step is to define the tools themselves.